**Briefing: The Three Problems the Brand Voice Plugin Says It Addresses**

Brand Voice, a plugin in the Claude marketplace on claude.com, works out how a company sounds by drawing on its existing documents and conversations. It turns that into enforceable guidelines and checks AI-generated content against the company's established tone and positioning. Its listing describes three situations in which a team would use it. The benefits below are the listing's own claims.

**Inconsistent output across a team.** A marketing or sales team uses Claude to generate emails, proposals and posts. Without shared guidelines, each person's output sounds different. The listing says Brand Voice gives everyone on the team the same guardrails, so AI-generated content stays consistent no matter who is writing the prompt.

**Onboarding a new hire.** A new sales or marketing employee needs to start producing content immediately. The alternative the listing describes is shadowing senior teammates for weeks to absorb the brand voice. With Brand Voice, the listing says, the hire generates on-brand content from day one, because "Claude already knows how the company sounds."

**Brand knowledge held in people's heads.** What the brand sounds like is known by a few senior people and recorded in scattered documents, not in a place Claude can use. The listing says Brand Voice pulls this material together into guidelines Claude can act on, "so institutional knowledge stops being a bottleneck."